**Async tools and `user.interrupt`**

Async tools change how a Claude Managed Agents (beta) agent calls its tools: in a session that has them, the agent writes scripts and makes its tool calls from those scripts. A `user.interrupt` event in such a session does more than stop the agent. On each thread that the interrupt reaches, it also ends the unfinished scripts and closes the calls that belong to them.